`deletion_protection` on a Claude Tag channel resource takes effect from Terraform state. Writing this line in the configuration doesn't unlock the channel until an apply has recorded it:

```hcl
deletion_protection = false
```

For that reason, a single apply can't both disable the protection and remove the channel. Apply the change first, then destroy `anthropic_beta_claude_tag_slack_channel` in a later apply. The Claude Tag API is a beta that only Claude Enterprise organizations can use.